**Building a change log for Claude Tag channel settings. What do `self_sleep` and `wake_level` map to?**

Both stand for one setting, `reply_mode`. Every change to the reply mode puts the two names together in the `updated_fields` list of `ccr_agent_updated`, the Activity Feed event for a setting change on a Slack channel or workspace. The feed has its own vocabulary, so translate the rest as well:

| Name in the feed | Claude Tag setting |
| --- | --- |
| `slackbot_version` | `enabled` |
| `system_prompt_addendum` | `instructions` |
| `default_model` | `model` |
| `default_environment_id` | `environment_id` |
| `guest_policy` | `guest_policy` |

Only `guest_policy` keeps its name. Changes are recorded while the Compliance API is on for your organization. The Claude Tag API is in beta and limited to Claude Enterprise organizations.